**Four questions developers ask before their first Agent Skills request**

Agent Skills package instructions, scripts and resources into folders that extend what Claude can do. In the Claude Messages API they are listed in the `container` parameter and run through the code execution tool, which must be present in `tools`. The answers below hold for both Anthropic's pre-built Skills and custom Skills.

*Will the PowerPoint file be in the response body?*
No. For each document a Skill produces, whether Excel, PowerPoint, PDF or Word, the response supplies a `file_id` attribute. That value identifies the file, and the content has to be downloaded with the Files API.

*Can a Skill work on a file I already have?*
Yes, in two steps. Upload the file with the Files API first, then point to it from the Messages API request with a container upload block. The Files API therefore sits on both sides of a Skill run: it takes input files in and it delivers generated files out.

*What does the `container` object in the response tell me?*
It describes the container, meaning the code execution environment in which the Skill ran. It carries the container's `id` and an `expires_at` timestamp. A later request that supplies the `id` reuses that container.

*My response ended with the stop reason `pause_turn`. What happened?*
Some Skill operations take more than one request, and `pause_turn` signals that the API paused a long-running one. Send the response back unchanged in a subsequent request so that Claude can continue its turn, and include the response's container ID in the same `container` object as the Skills. A request that omits the ID runs in a new container, and files from earlier in the turn are lost.